**`BetaRefusalFallbackInterceptor` in the Java Claude SDK**

`BetaRefusalFallbackInterceptor` is the Java name for the client-side refusal fallback middleware (beta), which retries Claude requests that end in a refusal. Its state is made by `BetaFallbackState.create()` and set on the request options builder:

```java
BetaFallbackState state = BetaFallbackState.create();
RequestOptions.builder().fallbackState(state);
```

If a retry of a non-streaming request returns an error, Java raises it, matching the Python and TypeScript SDKs.